Completing syntax and answering documentation questions is what traditional AI coding tools do, according to Anthropic: autocomplete reduces keystrokes, and chat assistants explain concepts. Implementing a feature from start to finish asks for more, since the system has to find its way through the code, grasp what depends on what, edit several files and check that the result works. Anthropic's article on the benefits of this shift calls the second approach agentic coding and names Claude Code as an example of such a system.